Reading a chat file's metadata, downloading its bytes and deleting it are three separate operations in the Claude Compliance API, grouped under its Files resource for chats. To learn about a file, send GET to `/v1/compliance/apps/chats/files/{claude_file_id}`. To fetch what it contains, send GET to `/v1/compliance/apps/chats/files/{claude_file_id}/content`. To remove it, which cannot be undone, send DELETE to `/v1/compliance/apps/chats/files/{claude_file_id}`.